**600 or 100 images: which number applies**

A request with 150 images fits within the Claude API's general allowance, yet it is too many for a model whose context window is 200k tokens. Those models accept up to 100 images, while the general figure is 600. Either way, the total is added up across every message in one request, not message by message. These two numbers are the Claude API's per-request image limit.